**I answered an MCP elicitation in my Bedrock session with `cancel`, then sent `accept` and got a 200. So the accept replaced the cancel?**

No. For an `agent.mcp_elicitation` in a Managed Agents session on Amazon Bedrock, the service applies only the first answer, and a later one has no effect. A 200 response from the beta Send Events endpoint does not show that your `user.mcp_elicitation_response` was applied. On a session that accepts events, a repeated answer gets a 200, and so does an answer sent after the call has ended.

To see which answer took effect, search the session's event list (not a child thread's) for an event carrying that `mcp_elicitation_id`.